**Baseline first, increments afterward**

Maintaining a copy of Claude Enterprise remote sessions through the Claude Compliance API takes two phases. The baseline is a single listing of every session in the default order. Increments then ask only for sessions active since a chosen time; they arrive with the least recently active at the top and have the same fields as baseline entries. That chosen time can be at most 30 days old on a run's first page, so a longer pause calls for a fresh baseline. Request increments from `GET /v1/compliance/apps/sessions/remote` with `order_by=updated_at` and either `updated_at.gte` or `updated_at.gt`.